A third-grade teacher in Ohio spends part of every Sunday preparing the week's lessons. She has thought about paying for an AI assistant to help, but her classroom budget is already spent on supplies, and she doesn't want another subscription out of her own pocket.

Anthropic announced that Claude for Teachers is free for verified K-12 educators in the US. K-12 means kindergarten through twelfth grade, so a third-grade teacher in Ohio is within the group the offer covers. The condition is verification: the free access goes to educators who are verified as US K-12 teachers. Once she is verified, Claude for Teachers costs her nothing, and it brings premium Claude capabilities, a library of teaching skills, and a link to evidence-based curricula.